**Q: We share one Kubernetes namespace across the team. How does a Binder Gauntlet run clean up without deleting a colleague's jobs?**

Through strict naming and narrow removal. The cluster rules for Binder Gauntlet, the miniprotein binder design skill in anthropics/life-sciences, give every object a name and two labels, where the run id is a short identifier you record in `TOOLS.md`:

```
name:   <run-id>-<step>-<suffix>
labels: app=binder-design,run=<run-id>
```

To remove anything, the Claude Code session is told to first list what carries both of the run's labels, then remove objects by exact name. It must never delete by one broad label on its own, and never across namespaces. The reason given is your situation exactly: in a shared namespace, a broad selector removes other people's work.